Less noise, achieved by understanding when code is actually vulnerable, and an understanding of what code means and intends rather than only which patterns it matches: these are two advantages claimed over traditional static application security testing (SAST) tools. The claim comes from the README of anthropics/claude-code-security-review, which makes it for the Claude Code Security Reviewer, an AI-powered GitHub Action whose default model is `claude-opus-5-6`. The README labels them contextual understanding and lower false positives.